A surf school runs its wave report assistant on Claude Platform on AWS, and the assistant keeps quoting forecasts from stale hobby blogs. The owner's developer wants Claude to consult only three forecast sites and wonders whether being on AWS narrows the options.

Web domain restrictions fit, and Claude Platform on AWS supports them through both APIs, for all models. With the Messages API, where the status is Available, the developer adds `allowed_domains` to the `web_search` or `web_fetch` tool in the request. With Managed Agents, where the status is Beta, the same field goes on the `web_search` and `web_fetch` entries of the agent toolset, and the `managed-agents-2026-04-01` beta header is required. The opposite field, `blocked_domains`, works in both places and names hosts to avoid. In Managed Agents, each list holds at most 64 ASCII domains, and `web_fetch` domains cannot include a path.